Rosa maintains an inventory spreadsheet for a travel agency's engineering team and wants a row describing a login provider registered with the Claude API. Before scripting the import, she needs to know which columns she could fill.

The Get Federation Issuer endpoint, `GET /v1/organizations/federation_issuers/{federation_issuer_id}`, returns a federation issuer, which is a registered external OIDC identity provider. Its example 200 response sets `type` to `"federation_issuer"` and includes these fields:

- `id`, `name` and `issuer_url`
- `jwks`, `check_jti` and `max_jwt_lifetime_seconds`
- `jwks_polling_disabled_at` and `poll_status`
- `created_at` and `created_by_actor_id`
- `updated_at` and `updated_by_actor_id`
- `archived_at` and `archived_by_actor_id`

In that example, `jwks` and `poll_status` are nested objects, so Rosa plans several columns for each. Her script authenticates with an `org:admin` OAuth access token, as Admin API keys are not accepted.